**Putting a new value on an existing tag key's list**

A new entry on a project tag key's value list comes from `POST /project_tag_keys/{project_tag_key_id}/values`, known as Add Project Tag Value in the Claude Admin API (project tags are in beta). Sending `GET` to that path runs List Project Tag Values instead. Dropping `/values` fetches the one key (Get Project Tag Key), and `GET /project_tag_keys` lists the keys (List Project Tag Keys). Each path follows `https://api.anthropic.com/v1/organizations/apps`. The key has to exist already, since creating tag keys, like creating projects, is outside what the Admin API can do.